**Simple string comparison of `iss` in MCP**

Simple string comparison (RFC 3986 Section 6.2.1) is how a Model Context Protocol (MCP) client tests an `iss` parameter found in an authorization response against the issuer it recorded earlier from validated authorization server metadata. In MCP specification version 2026-07-28, the comparison happens whenever `iss` is present, whether the metadata field `authorization_response_iss_parameter_supported` is `true`, `false` or absent. Comparing without the advertisement is an application of the local-policy provision in RFC 9207 Section 2.4. It accommodates authorization servers that emit `iss` before updating their metadata.